Zanele manages quality for a company that writes product manuals. Her team has told an agent what result it should reach, and she wants a status column that shows where the assessment of that result stands.

The object that her developer needs is `BetaManagedAgentsOutcomeEvaluationResource`, part of the beta Managed Agents Sessions API on the Claude platform. It holds the evaluation state for a single outcome, where the outcome is one defined via a `define_outcome` event.

Two details shape the design. The resource covers a single outcome, so each value in Zanele's column belongs to one outcome only. The definition and the evaluation are also separate things: the `define_outcome` event defines the outcome, and `BetaManagedAgentsOutcomeEvaluationResource` is where its evaluation state is held.